**Access token validation at the MCP server for Managed Agents**

An access token issued from a workload authorization grant is validated at the MCP server like any other access token. The grant itself, a short-lived JWT that identifies a Claude Managed Agents agent and its organization, goes to the OAuth authorization server's token endpoint. That server verifies it and returns the bearer token that the agent uses for the MCP server. Workload authorization grants are in beta and available by request.